An order lookup is useless without an order ID, so the agent must learn that the tool takes one. When you declare a custom tool (one implemented by your code) in Claude Managed Agents (beta), the entry in the agent's `tools` states its type, name and description, and one more field lists the arguments. Here that field, `input_schema`, requires a string called `order_id`:

```json
{
  "type": "custom",
  "name": "get_order_status",
  "description": "Look up an order in the internal fulfillment system by order ID.",
  "input_schema": {
    "type": "object",
    "properties": {
      "order_id": { "type": "string", "description": "The order ID" }
    },
    "required": ["order_id"]
  }
}
```